Which alert should fire when the money runs out? A car dealership group's listing writer pages its finance lead only on HTTP 429, and the developer wants to know whether that catches every spending stop on the Claude API.

It does not, because spending caps show up under two status codes:

- **400:** usage has reached a spend limit that you set yourself on the organization or on a workspace.
- **429 `rate_limit_error`:** the organization has reached the monthly spend cap of its usage tier.

One exception blurs the line. A spend limit on the Claude Code workspace is also self-set, but it can return a 429 instead of a 400.

The alert therefore has to look at 400s as well. A 400 also covers malformed requests, so the handler should read the error's `message` to see whether it names a problem with the request.